An alumni network sends fifty class-reunion messages to the Claude API in one prompt. Reviewing his own wording, the developer notices that it never says all fifty must be examined, and it doesn't say how many problems may be reported.

Anthropic's batch content moderation prompt, used in Python with `claude-haiku-4-5-20251001`, covers both points in a closing list that follows the required JSON format:

```
Important Notes:
- Remember to analyze every message for a violation.
- Select any number of violations that reasonably apply.
- Do not include markdown formatting or code fences in your response.
```

The first note asks Claude to check each message in the batch. The second sets no fixed count and asks for whichever violations reasonably apply. The developer can paste this list at the end of his prompt. Larger batches might still bring a slight decrease in quality, so fifty per request is worth testing.